Gabriel set out to build a simple invoicing tool for plumbers. Two months later it also has a calendar, a parts catalog and a chat window, and he cannot remember making a bad decision along the way.

Anthropic's Founder's Playbook for AI-native startups calls this "zero-friction scope creep." Scope creep, the gradual growth of a product past its plan, has always been a startup risk. The traditional check on it was the real cost of engineering time, and the playbook says that check no longer exists in the same way when a feature takes an afternoon instead of a sprint.

Each addition is defensible on its own, and it does not feel like creep because agentic coding makes it so little effort. As the product sprawls beyond its original boundaries, though, the founder risks losing direction and momentum. The playbook's antidote is a scope definition written before building begins.